**`POST /v1/organizations/claude_tag/bundles/$BUNDLE_ID/credentials`**

This Claude Tag API request (beta, Claude Enterprise plan) adds a credential, a secret Claude uses without seeing it, to the bundle whose `id` is `BUNDLE_ID`. The body has `display_name`, `allowed_hosts` and `auth`. Anyone who can work with Claude where the bundle applies can then have Claude use it, so restrict the secret's access.

```bash
curl -X POST \
  "https://api.anthropic.com/v1/organizations/claude_tag/bundles/$BUNDLE_ID/credentials" \
  -H "content-type: application/json" \
  -H "x-api-key: $ANTHROPIC_API_KEY" \
  -H "anthropic-version: 2026-10-21" \
  -H "anthropic-beta: experimental-claude-tag-2026-10-21" \
  -d @- <<EOF
{
  "display_name": "Billing API",
  "allowed_hosts": ["billing.example.com"],
  "auth": {
    "type": "bearer",
    "headers": [
      {"name": "Authorization", "value": "Bearer $BILLING_API_KEY"}
    ]
  }
}
EOF
```